Retargeting a pull request, for example moving it to the default branch after the pull request below it merges, makes the pull request review crew's check wait. In `pr-review-crew` (anthropics/claude-quickstarts), the check stays pending until the crew has reviewed the whole pull request and counted the people needed for the new base. That new count is never lower than an earlier one. The crew skips its own stacked pull requests, except when they go into the default branch.